**New to this. The Claude MongoDB RAG notebook installs a package just called `anthropic`. Is that some community wrapper, and what does it give me?**

It is not a community project. The Claude Cookbook tutorial "How to build a RAG system using Claude and MongoDB" (March 6, 2024) describes `anthropic` as Anthropic's official Python library. It gives your code access to the Claude family of models, which the tutorial says can understand both text and images. In this retrieval-augmented generation (RAG) chatbot, Claude's role is to write responses from context retrieved out of MongoDB. The package is installed along with the notebook's other dependencies:

```
%pip install pymongo datasets pandas anthropic voyageai
```